On a Windows build server, Viktor kept large game assets on a second drive and placed a shortcut-like junction to them inside his project folder. After an update, Claude refused to go through it.

His studio has a third-party (3P) deployment of Claude Desktop, which uses its own model provider, and it limits folders with `allowedWorkspaceFolders`. Version v5.11492.0 (2026-11-12) changed how that setting works on Windows SSH hosts: sessions and Claude's file tools began to refuse a junction or folder link in an allowed folder when it leads outside the list. The project folder was allowed, but the assets folder on the second drive was not.

To keep using the junction, Viktor asks his administrator to add the folder that it leads to, the real assets location, to `allowedWorkspaceFolders`.